**Questions and answers: taking the MCP chatbot lessons to your own project**

*The course project contains both `mcp_client.py` and `mcp_server.py`. Will my own project need both?*

Usually not. The command-line chatbot in Claude Academy's course "Building with the Claude API" has `main.py`, `mcp_client.py` and `mcp_server.py` among its main files, and it implements both sides of the Model Context Protocol (MCP). That arrangement exists purely for teaching, to show how a client and a server communicate. Real-world projects typically implement one side or the other.

*Which side should I write?*

Connecting to MCP servers that already exist calls for an MCP client. Making your own service available to other developers calls for an MCP server.

*I just added an MCP server to my API project. What should I do before adding the next feature?*

Ask the running system one question whose answer you already know, and confirm that the reply is right. Claude Academy recommends this check for every new layer in an API project, and it counts a tool, a data source and an MCP server each as a layer. The check belongs between layers: finish one, test it with the known question, and only then build the next.

*Why insist on a question I can already answer?*

A known answer lets you judge the reply immediately, which turns the current state of the system into a verified baseline. When something breaks later, a verified baseline is the only kind you can debug against. In the course chatbot, the first such question is "what's 1+1?", with 2 as the required answer.